A researcher who runs long analyses, or who needs more usage than a free Standard seat provides, fits a Premium seat on the Claude Team plan for scientists. That seat type raises the limits for long-running analyses and provides five times more usage. During the plan's 12-month discount period it costs $15 per user per month.